The Verification Portal is the site where organizations and individuals manage their participation in Anthropic's Cyber Verification Program (CVP), the program that lets verified security professionals use Claude models for advanced security work with fewer interruptions from cyber safeguards. Its program page offers a download of the CVP application together with the terms. The file comes as a PDF, so an applicant can keep a record of what was submitted and what was agreed to.